# Two ways to bill, and what an operator swap does to each

An app that uses Linked billing (in beta on the Claude API) charges Claude usage to a customer's own Claude organization by one of two routes. The back end can call as the app's operator service account and name the customer's user profile, or it can send the customer's own OAuth access token. Selecting a different operator service account in the Claude Console affects these routes differently.

Shortly after the change, two kinds of request stop billing customers: those carrying a customer access token that you already hold, and those made as the earlier service account. Requests as the new operator can still bill linked customers. The exception is an app with operator-only authentication turned off, where only customers' own access tokens can bill.

Refreshing does not rescue the old tokens. `auth.claude.com` answers each refresh of a working token with `unauthorized_client`, and it does the same when the operator was archived. A token that had already been revoked or had expired gets `invalid_grant` after a change, whereas after an archive it can get either error.

Recovery from a change follows the same split. First, the back end must authenticate as the new operator, and that account has to be a member of the app's default workspace. Next, each customer whose tokens you use must be linked again. Customers billed only as the operator service account need no further action.

The wording is precise here. "Link again" means following the procedure Link a customer again, which covers each case. "Approve again" is a different action: the customer repeats their original approval with their existing user profile, without being unlinked first.